**Q: Re-importing from claude.ai into Claude Desktop on 3P: will I get everything twice?**

No. Running the import from claude.ai a second time in Claude Desktop on third-party (3P), the mode that uses your organization's own inference provider, does not create duplicates.

There is one side effect to plan for. Chats and projects that you deleted in Claude Desktop since the earlier import come back when you import again. If you imported a project in the first round, deleted it in Claude Desktop, and then re-imported to collect newer conversations, that project reappears. Re-importing is still how new claude.ai activity reaches Claude Desktop, since each import is a one-time copy.